The kickoff invite for a container-port operator's safeguards project has an empty attendee list. The developer of its internal Claude berth-planning assistant needs to know which colleagues to add.

For Enterprise Frontier Safeguards (EFS), a beta feature on Claude Platform, three roles belong on the invite:

- **A cloud admin** runs a setup file from the Claude Console, for Amazon S3 or Google Cloud Storage. The file creates the bucket and a key and gives Anthropic access.
- **An Organization Admin** works in the Claude Console to connect the bucket, turn on EFS for each workspace, and attach any key.
- **Reviewers** from the port operator's own staff review Safety Cases.

The first two roles carry out the setup. The reviewers' work comes afterward, so the developer asks for those people to be named for the period after launch.